A request for a company newsletter from Claude has three parts. The user names the week to be summarized, points to the channels or topics that matter most, and asks for an interactive publication with data visualizations that show data and trends. Claude Academy's example opens with "Create a weekly digest for Oct 14-20 for my company" and later adds "Include data visualizations where useful." Claude also needs access to the user's workspaces to gather the material.